**Archiving a paused agent's session: the order of steps**

Archiving a session on a self-hosted Claude Managed Agents server can't be undone, and the session can lose `/workspace` at the stack's next check, which can come at once. For a paused agent's session, the order is therefore fixed:

1. Follow all the steps to stop the sandbox.
2. Copy the files.
3. Archive the session.

With the built-in roles, only an administrator can archive it while an administrator's pause is in place.